**Usage credit events: billing turned on, promotional grant claimed**

Turning on usage credit billing for an organization and claiming a promotional usage credit grant are separate events in the Claude Compliance API, and each has its own activity type. The billing event is listed by `GET /v1/compliance/activities` as `extra_usage_billing_enabled` (object `ExtraUsageBillingEnabled`). The claimed grant is listed as `extra_usage_credit_granted` (object `ExtraUsageCreditGranted`). Both type names start with `extra_usage` even though the events concern usage credits.